A user who already has a Vapi, Retell, LiveKit or Pipecat config can have Claude convert it. What comes out of that conversion is a draft on a voice AI platform whose agents make and take phone calls. Claude does this through the platform's plugin in the Claude marketplace, and both the platform and the plugin are named Speko.